Cached versions only, and a 404 on the checksum lookup: that is what a Go module from a lesser-known host receives in a Claude Managed Agents (beta) sandbox with `limited` networking, whether it is requested directly or pulled in as a dependency. The 404 blocks a new `go.sum` entry, while versions already in that file skip the lookup. Full service goes to most modules on well-known public hosts like `k8s.io`, `golang.org` or `github.com`, a set that Anthropic maintains and `allowed_hosts` cannot extend. The two services involved are `proxy.golang.org` and `sum.golang.org`.